**The same 403, two different codes**

Diego handles support tickets for a university's platform team. Two colleagues report that removing a member from the department's Anthropic organization returned "403", and he is about to merge their tickets as duplicates.

The status alone does not show that they hit the same problem. The Claude API's Remove User endpoint (`DELETE /v1/organizations/users/{user_id}`, a beta organization endpoint) has two endpoint-specific error codes that share HTTP status 403:

- `api_key_requester_unconfirmed`
- `sandbox_egress_restricted`

Each is delivered as the value of `error.details.error_code` in the response body. Diego asks both colleagues to paste that field from their responses, and he merges the tickets only if the codes match. The endpoint can also return the API's general HTTP errors, so a failed response may show neither code.